**Error handling for AWS and GitHub operations in the Long-Horizon Coding Agent Demo**

Anthropic's riv2025-long-horizon-coding-agent-demo repository, the Long-Horizon Coding Agent Demo built for AWS re:Invent 2025 and now archived, wraps most of its AWS and GitHub operations in try/except blocks with fallback behavior. The outcome of a failure depends on the operation. When CloudWatch metrics fail, the container keeps running. When fetching the GitHub token fails, the container exits with an error. The demo itself is an autonomous agent that builds full-stack applications from GitHub issues on AWS Bedrock AgentCore with the Claude Agent SDK.